**Screenshots eat my context, so I swap older ones for "[image removed]". Does the Claude API care?**

Under preserved thinking it does. A replayed `thinking` block verifies only when the history before it is unchanged, and dropping, shrinking or placeholder-swapping images or documents in earlier turns changes that history. The diagnosis is `media_stripped`, with kind `blocks_removed` or `blocks_modified`.

Two changes avoid it. Downscale media at ingestion, so the first version you send is the one you keep. And when a tool produces an image, return it inside that tool's `tool_result`, where server-side context editing can clear it later. Look for image caps and code that resizes stored turns when you search for the cause.